Duplicate callbacks on rejoin are avoided in a Zoom Video SDK Web app by removing listeners during cleanup. That cleanup also covers leaving or ending the session and releasing helper and client resources. Separately, SDK version compatibility should be checked again ahead of any deployment update. The Zoom plugin for Claude groups these points in its "Video SDK Web 5-Minute Preflight Runbook" under the step named "Confirm Cleanup + Upgrade Posture".